An eviction matter has settled, and the student who handled it wants to mark it finished before leaving for summer. Her clinic chose the lightest form of oversight, so she assumes she can close it herself. Under the `/semester-handoff` skill in Anthropic's claude-for-legal legal-clinic plugin, she cannot. Case-closing memos always get professor sign-off before the case is marked closed in the handoff document, "regardless of supervision-style choice". The clinic's `CLAUDE.md` sets one of three styles: formal review queue, configurable flags, or lighter-touch. Even under lighter-touch, where ordinary memos carry only the standard AI-assisted label, case-closing memos still route to the professor before closure. The skill treats closing a case as a consequential action, so the student sends the memo to her professor and waits for sign-off.